The nightly build of a recipe-blog assistant fails on one new line. A teammate added code that gives the agent lasting notes on the blog's voice, and in the build image the Python client has no `client.beta.memory_stores`. Someone suggests forcing the feature on with a hand-set header.

The cause is an outdated SDK, and the fix is upgrading to the latest release. Memory stores, the Claude Managed Agents feature for text documents that persist across sessions, are in public beta under the header `agent-memory-2026-07-22`. A current SDK sets that header itself on all `client.beta.memory_stores.*` calls, so this needs nothing extra:

```python
store = client.beta.memory_stores.create(
    name="Blog Voice",
    description="Tone, banned phrases and recipe formatting rules.",
)
```

Adding `managed-agents-2026-04-01` to such a call would break it, since a memory store request with both headers returns a 400.